**Is there an update call for invites?**

*Looking for the Admin API endpoint that edits a Claude Enterprise invitation. The candidate gave us a different email address after we sent it.*

The way to change a pending invitation's email address or role is to replace it. Withdraw the old invite, then create a new one with the right details:

```
DELETE /v1/organizations/invites/{invite_id}
POST /v1/organizations/invites
```

Check the status before the first step, because only an invite that reads `pending` can be withdrawn. One that is already `accepted` or `expired` cannot be. Both calls need an Enterprise Admin API key with `write:members`, and creating the replacement sends an invitation email to the new address.